A board-game publisher is building a rules assistant on the Claude API and wants it to sign in with identity-server tokens. The developer's open question is how Anthropic will get the public keys that prove a token's signature is real.

In Workload Identity Federation (WIF), that choice is made when the federation issuer is registered. The `jwks` field controls where the keys (the JWKS) come from, and `jwks.type` picks one of three modes:

- `discovery`, the default, suits an identity provider with a standard OIDC discovery document on the public internet.
- `explicit_url` suits a provider where only the JWKS is publicly reachable.
- `inline` means the developer supplies the keys and Anthropic makes no outbound request.

Each type has its own companion fields, such as `discovery_base`, `url` or `keys`. These are mutually exclusive, so the publisher's `jwks` object carries only the fields of its chosen type.